**We have a second account for overflow. Could a chat that began in the main account continue there once we're on Claude Opus 5.6?**

Only plan on that if the two accounts are linked. With several accounts in use, each conversation should stay in the account where it started, or in a linked one. Record the original account with every conversation so that later Messages API requests are routed to the right place.

This step is part of migrating to Claude Opus 5.6 from Claude Opus 5.5, 5, 4.8, 4.7, 4.6, 4.5, 4.1, or Claude Sonnet 5. If you use a single account, there's nothing to change here.